`decryptContext` is the Node.js sample function in the partner-built Zoom plugin (Anthropic's knowledge-work-plugins repository) for reading `X-Zoom-App-Context`, the encrypted header that Zoom sends when loading a Zoom App's frontend. It base64-decodes the header, slices out IV, ciphertext and auth tag, hashes the app's client secret into the key, and returns parsed JSON.

```javascript
const crypto = require('crypto');

function decryptContext(header, clientSecret) {
  const buf = Buffer.from(header, 'base64');
  const iv = buf.slice(0, 12);
  const encryptedData = buf.slice(12, buf.length - 16);
  const tag = buf.slice(buf.length - 16);

  const key = crypto.createHash('sha256')
    .update(clientSecret)
    .digest();

  const decipher = crypto.createDecipheriv('aes-256-gcm', key, iv);
  decipher.setAuthTag(tag);

  const decrypted = Buffer.concat([
    decipher.update(encryptedData),
    decipher.final()
  ]);

  return JSON.parse(decrypted.toString());
}
```